Every morning a recruiter retypes the same background for Claude: the hiring channels she follows and the way she likes her replies to sound. She keeps the text in a sticky note and pastes it in before asking for her roundup of unread messages. Anyone who runs the message sweep in Claude Cowork daily should create a project for it. The sweep groups unread Slack, Teams and Gmail messages by topic and drafts replies for the ones that need an answer, and a project keeps her channel list and reply preferences attached to that work. She creates the project once and runs the daily sweep there.